A site reliability engineer looks after a long-running agent built on the TypeScript Agent SDK. After restarts, she lines up her restart times against the agent's logs by hand to work out which turns picked up interrupted work.

The final result message, `SDKResultMessage`, gives her this directly. Its optional `resume_reason` field is a string that says why the turn continues one that a restart interrupted. The field is present on both arms of the type, the success arm and the error arm, so she can read it without checking `subtype` first and still catch continued turns that ended in an error.

```typescript
function noteResume(result: SDKResultMessage) {
  if (result.resume_reason !== undefined) {
    console.log(result.session_id, result.subtype, result.resume_reason);
  }
}
```

Because the field is optional, her code tests for it before logging.